`enable-outbound-web-identity-federation` is the `aws iam` subcommand to run when Claude Platform on AWS answers every request with `"Outbound web identity federation is disabled for your account"`. The full command is:

```bash
aws iam enable-outbound-web-identity-federation
```

It is run one time per AWS account. An organization with three AWS accounts showing this error would therefore run it three times, once in each.